**A reader who also needs history and the ability to respond**

Basic read access to your Enterprise Frontier Safeguards (EFS, beta) S3 bucket covers neither file history nor writing. To see earlier versions, a user also needs `s3:ListBucketVersions` and `s3:GetObjectVersion`, kept to `transcripts/`, `review-cases/`, `review-responses/`, `review-summaries/`, and `review-notices/`. Responses have to stay readable to Anthropic, which means the bucket's default encryption and no other KMS key. Writing them takes `kms:GenerateDataKey` on the key and `s3:PutObject` on `review-responses/*`.